UKG Anywhere, the Claude marketplace plugin that brings HR and workforce data into Claude via the UKG MCP server, has a stated purchase route. Its listing says: "To purchase UKG Anywhere, UKG customer administrators can request purchase". The people named for this step are therefore administrators at organizations that are UKG customers.